# Code review: classifying RBAC Roles in Python

A teammate submitted this Python for an admin tool in a Claude Enterprise organization, the only kind of organization with access to the RBAC (role-based access control) Roles API. The variable `roles` is the parsed `data` array from the Claude API's `GET /v1/organizations/rbac_roles`.

```python
editor = next(r for r in roles if r["display_name"] == "Project Editor")

for role in roles:
    editable = role["source"]["type"] != "built_in"
    print(role["display_name"], editable)
```

**Comment 1: the lookup depends on a name that can change.** For a built-in role, `display_name` is Anthropic's name for the access the role grants, and Anthropic may rename it. After a rename, the comparison with `"Project Editor"` would match nothing. Save the role's `id` and look the role up by that.

**Comment 2: the `!=` test assumes there are only two kinds of role.** A role's `source` is `{"type": "built_in"}` or `{"type": "custom"}` at present, but more values of `type` may be added. A role that is not `built_in` must not be taken to be `custom`.

**Comment 3: test for the value that grants editing.** Anthropic provisions `built_in` roles, and the organization's administrators can neither change nor delete them. Administrators can do both to `custom` roles. The `editable` flag should therefore be true on an exact match with `custom`, and an unfamiliar value should be reported as unknown.

Revised code:

```python
EDITOR_ROLE_ID = "rbac_role_016J8xVtKpDq3Wy9ZmN2hR4s"
editor = next(r for r in roles if r["id"] == EDITOR_ROLE_ID)

for role in roles:
    kind = role["source"]["type"]
    if kind == "custom":
        status = "admins can change or delete"
    elif kind == "built_in":
        status = "fixed by Anthropic"
    else:
        status = "unknown source type"
    print(role["display_name"], status)
```